Two cleanup actions close out a Zoom Video SDK session on Android: the app should unsubscribe its listeners and release resources. Either a leave or a disconnect is the moment to do them. In flowchart form, the stage is labelled "Cleanup listeners and media" and follows "Leave session". The guidance is the final step of the Android Lifecycle Workflow page, found in the Zoom plugin for Claude within Anthropic's knowledge-work-plugins repository.